**What the math-olympiad skill strips before verification**

The math-olympiad skill, from the plugin of the same name in anthropics/claude-plugins-official, tells Claude to clean each solver agent's output before any verification happens. Three kinds of material are removed: all thinking-block content, all prose of the "Let me try..." / "Actually wait..." / "Hmm" kind, and all false starts and backtracking. Claude extracts only the Method, Proof and Answer sections. The verifier never sees how the solver got there.